**Q: Claude Sonnet 5.5 to Claude Opus 5.6, with context editing turned on. Same behavior when tool results are cleared?**

Not quite. Context editing (beta) can clear tool results from the context, and Claude 5.5 and earlier models receive a warning before that happens. Claude Opus 5.6 receives no such warning, so an agent that used it as the cue to write things down has lost that cue.

Run your agent on Claude Opus 5.6 and check whether it saves the results it needs in time, for example by storing them with the memory tool. If it doesn't, find the tools that return those results and list them in the `exclude_tools` option of context editing.